# How to deploy a Claude Code plugin marketplace as an administrator

These steps are for the administrator who controls Claude Code managed settings and wants a company's plugin marketplace (a `marketplace.json` catalog of plugins) active for everyone.

1. **Register the marketplace.** Add it to `extraKnownMarketplaces` in managed settings.

2. **Turn its plugins on.** Use `enabledPlugins`, also in managed settings, so that people don't have to run the add and install commands themselves.

3. **Set the update policy.** Background auto-update is Claude Code's unattended refresh of marketplaces and installed plugins after a session starts. For a marketplace your company hosts, it's off by default, and the owner can't change that because `marketplace.json` offers no field for it. Either each user enables it or you do. To enable it for everyone who receives your managed settings, put this on the marketplace's `extraKnownMarketplaces` entry:

   ```
   "autoUpdate": true
   ```

4. **Account for people without a git-host account.** They can't clone a private git repository, so arrange one of these instead:
   - Ask the owner to use entry sources that need no git account, such as an `archive` zip fetched over HTTPS or a public git repository. For a `github` source, users without a GitHub SSH key set `CLAUDE_CODE_PLUGIN_PREFER_HTTPS=1`.
   - Provide a pre-populated plugins directory, the same approach that seeds containers and CI.
   - On a Team or Enterprise plan, distribute the marketplace through the **Marketplaces** tab or page in claude.ai **Organization settings**, where users' git credentials aren't involved. On github.com and gitlab.com the repository must be private or internal, and organization sync accepts only some plugin source types.